**Does your environment have an OIDC identity provider?**

That question settles how to authenticate setup of a Model Context Protocol (MCP) tunnel on Claude Platform, currently in research preview. SPIFFE, cloud IAM and a Kubernetes cluster all count as OIDC identity providers, and having one points to Workload Identity Federation, the option called programmatic access. Lacking a provider, or simply running a test, points to the other option, manual credentials.